A maintenance programmer inherits an old Zoom Revenue Accelerator integration and must move it off deprecated calls. She hopes the permissions can stay as they are.

Mostly they can, with one exception to check. The granular scopes reference in the Zoom plugin, a partner-built Claude plugin in Anthropic's knowledge-work-plugins repository, maps Zoom API endpoints to OAuth scopes, the permission strings an app requests. It lists most Revenue Accelerator Accounts and Conversations endpoints twice, once marked [Deprecated] and once current, usually with identical scopes.

"Add new comments to the conversation" breaks the pattern. The deprecated version is listed with:

```
zra:write:conversation_comment
zra:write:conversation_comment:admin
```

The current version is listed with:

```
zra:read:list_conversation_comments
zra:read:list_conversation_comments:admin
```

So the reference shows a write scope for the old endpoint and a read scope for the current one. If her integration posts comments, this is the entry whose scope changes in the migration.